To enumerate the Artifacts that belong to the organizations under a parent organization, a client of the Claude Compliance API sends a GET request to `/v1/compliance/apps/code/artifacts`. This operation is named List Code Artifacts. Its ordering key is the Artifact identifier, a tagged ID such as `cart_01Tu9VwXyZaBcDeFgHiJkLmN`, so an Artifact's position in the list does not reflect its creation time.